**I'm new to this and got a scare: Claude Code started testing my app and most of my other windows disappeared. Did it close them?**

They were hidden, and they come back. During computer use in the Claude Code CLI on macOS, Claude can take full control of your screen. When it does, other visible apps are hidden so that Claude interacts only with the apps you approved for the session.

Your terminal window is the exception: it remains visible so you can follow what the session is doing. Once Claude finishes the turn, the hidden apps are restored automatically, with no action needed from you. The approval prompt for an app also tells you in advance how many other apps will be hidden if Claude will take full control.